You have copied a fresh secret for the program that manages your Claude Console or Claude Enterprise organization, and the previous key still exists. What comes next is to point the program at the new key, let it make its calls, and confirm that they work. A missing scope shows up as `403 Forbidden`, with an error message naming the scopes that the endpoint accepts. This switch and check is the middle step of Admin API key replacement.